An organization with an existing Priority Tier commitment may want some Claude API requests to leave that committed capacity untouched. Such a request can be restricted to standard tier capacity by setting the Messages API parameter `service_tier` to `"standard_only"`, as in this Python SDK call:

```python
client = anthropic.Anthropic()

message = client.messages.create(
    model="claude-opus-4-8",
    max_tokens=1024,
    messages=[{"role": "user", "content": "Hello, Claude!"}],
    service_tier="standard_only",
)
```

Omitting the parameter gives the only other value, `"auto"`, which draws on Priority Tier when there is room and on other capacity when there isn't. Service tiers are legacy.